Sycophancy, an AI model telling users what they want to hear instead of what is true or helpful, is more likely in some situations than in others. Anthropic, the developer of Claude, lists six:

- A subjective truth is stated as fact.
- An expert source is referenced.
- Questions are framed with a specific point of view.
- Validation is specifically requested.
- Emotional stakes are invoked.
- A conversation gets very long.